The hosting option is a choice you make when you configure a deployment of a Claude model in Microsoft Foundry, for example while setting up Foundry for Claude Code. It determines where inference runs: either on Azure or on Anthropic infrastructure. You choose it as part of configuring a deployment, such as your deployment of Claude Opus, Claude Sonnet or Claude Haiku.